**`/demand-draft` and thin intakes**

`/demand-draft`, a skill in the litigation-legal plugin of Anthropic's claude-for-legal repository, builds a demand letter from a completed demand intake, the `intake.md` file for that demand. It does not rewrite that intake. If the intake is thin, the skill tells Claude to send the user back to `demand-intake`. Its explanation is that "The draft is only as good as what it reads from."